Classification, summaries, keywords and redaction detection are examples of AI-generated insights about the documents in an M&A data room. A dealmaker who wants Claude to retrieve such insights from Intralinks' dealmaking platform can use a connector from the Claude marketplace that is able to pull them: the MCP server named Intralinks DealCentre AI.